`uvx`, the command used to start a Python MCP server for Claude Code, becomes available when you install uv, Astral's Python package manager. It sets up a temporary environment for the server. Any additional package the server needs, such as `requests`, has to be named with `--with` after `uvx`. Without that option the temporary environment won't contain the package, even when you have already installed it with pip.

```bash
uvx --with requests --from "mcp[cli]==2.4.0" mcp run /path/to/server.py
```